An internal HR help bot, built on the Claude API, occasionally states vacation rules that appear nowhere in the employee handbook. The engineer who maintains it has one afternoon and wants to know which prompt changes to try first.

Made-up or context-contradicting output of this kind is known as hallucination, and Anthropic names three basic strategies for minimizing it in Claude:

1. **Allow "I don't know."** The prompt explicitly permits Claude to admit uncertainty, which can drastically reduce false information.
2. **Ground answers in direct quotes.** For long documents (more than 20k tokens), Claude extracts word-for-word quotes before doing the task.
3. **Verify with citations.** Claude cites quotes and sources for each claim, so the answer can be audited, and it retracts any claim for which it finds no supporting quote.

All three can be written into the bot's prompt. They reduce hallucinations significantly without eliminating them.